**Q: I use AI assistants all day, and sometimes they seem to lose the thread completely. Other times they're sharp. Are there specific situations where I should expect trouble?**

Yes. Claude Academy's AI Capabilities and Limitations course lists the situations that put an AI model's working memory in its limitation zone:

- The document or the conversation is very long.
- You expect continuity across sessions.
- Critical information is buried in the middle of long input.

Working memory here means the context window, the fixed-size workspace that a model can attend to. When the assistant loses the thread, check whether one of these situations describes your session. By contrast, a model is in its capability zone when the material fits comfortably, the session is current, and you are supplying relevant context.